A developer is building a progress panel for a grant-writing assistant. Long step titles show up cut off, and he is unsure how much room the layout needs for labels. The steps belong to a workflow run in Claude Managed Agents (beta): the execution of a program that the agent writes to run many agents, organized in phases such as reading documents and then reconciling findings.

The server does the trimming. It shortens the `name` of a run or a phase to 64 characters and the `description` to 256 characters. In the C# and Go SDKs these fields are `Name` and `Description`. The panel can be sized for those two lengths, and asking the agent for short names keeps titles from being cut.